**Q: Which JSON Schema draft does the SEP-1330 meta-schema use, and what was it for?**

It uses draft-07. SEP-1330, a Model Context Protocol (MCP) proposal created on 2025-08-11, includes a JSON meta-schema (a schema that describes valid enum schemas) with this declaration:

```json
"$schema": "https://json-schema.org/draft-07/schema"
```

The authors proposed it as the replacement for the `EnumSchema` that was then in the MCP specification's `schema.json`. Be careful about copying it as if it were the live definition. SEP-1330 has reached Final status and is preserved as a historical record of the accepted design, so changes made to the protocol after finalization do not appear in it. For authoritative requirements, read the current MCP specification and its changelog.